**Three error types keep coming up in the Claude browser toolset. Which ones end the run?**

Only one of them does. In the beta browser toolset for the Python and TypeScript SDKs, an error raised by a member (one of your driver's action methods) or by the SDK itself is handled by its type:

- `ToolError`: Claude reads the message as an error result, and the run carries on.
- `ToolsetUsageError`: Claude reads nothing, and the run stops.
- Anything else: Claude gets an error result reading `ClassName: message` in Python or `Error: message` in TypeScript, and the run carries on.

One exception applies. Any error raised from the state-reporting method, `_browser_state` (TypeScript: `browserState`), makes the SDK raise `ToolsetUsageError`, even when that error is a `ToolError`.